"Help me with my essay on the French Revolution," types Kwame, a history undergraduate. The reply is generic, so he rewords the same single line three times and gets three more generic replies. He suspects the trouble is in what he is telling the AI, but he doesn't know what else to cover.

Description is the competency he needs. It is one of the four Ds of the AI Fluency Framework (Delegation, Description, Discernment and Diligence), taught in Claude Academy's AI Fluency for Students course. Description covers three aspects of communicating with an AI: product, process and performance. Kwame can use those three as a checklist for his next request and ask whether his message addresses each one. Description also pairs with Discernment, the framework's critical evaluation competency, in a continuous feedback loop.